**Q: We run on Claude Platform on AWS. I figured session deletion still goes to api.anthropic.com, correct?**

No, the host differs. On Claude Platform on AWS, the beta Delete Session request for a Managed Agents session goes to a regional address, `https://aws-external-anthropic.$AWS_REGION.api.aws/v1/sessions/$SESSION_ID`. Anthropic's example sends it with the version, beta and workspace headers, plus AWS signing:

```bash
curl https://aws-external-anthropic.$AWS_REGION.api.aws/v1/sessions/$SESSION_ID \
    -X DELETE \
    -H 'anthropic-version: 2026-10-21' \
    -H 'anthropic-beta: managed-agents-2026-04-01' \
    --aws-sigv4 "aws:amz:$AWS_REGION:aws-external-anthropic" \
    --user "$AWS_ACCESS_KEY_ID:$AWS_SECRET_ACCESS_KEY" \
    -H "x-amz-security-token: $AWS_SESSION_TOKEN" \
    -H "anthropic-workspace-id: $ANTHROPIC_AWS_WORKSPACE_ID"
```

Your workspace is named by the `anthropic-workspace-id` header, and the deletion is permanent.